**When a harness regenerates its tools on every request**

Rebuilding the tool list per request risks small differences, and on Claude Fable 5.1 a changed definition or a changed set of plain tools invalidates the `thinking` blocks that came before. To stop this, keep every tool's name, description and `input_schema` constant for the conversation's whole life, and bring tools in or take them out by reference. Those two practices are the fix for the preserved-thinking breaks that the Claude API reports as `tool_schema_changed` and `tool_set_changed`.